A Claude Console organization can retrieve the spend limits of a single workspace instead of its whole list. The match is made on each limit's `scope.workspace_id` value, an identifier that starts with `wrkspc_`. Any organization that is not a Claude Console organization receives a 400 error for this filter. The filter is the optional `workspace_id` query parameter on `GET /v1/organizations/spend_limits` in the Claude API. That endpoint is in beta (`anthropic-beta: spend-limit-reads-2026-09-26`), and Console listing is an early access preview requested through the Anthropic account team.